A plant manager has two vendor defects on his desk. One is new and was caught on the floor. The other came back after a fix was closed out, and bad parts have already shipped. He needs to know whether the handoff to purchasing shows the difference.

It does. The supplier-caused flag in the claude-for-manufacturing plugin, passed from `root-cause-capa` to `supplier-quote-request`, carries two fields for this:

```yaml
recurrence: recurrence_prior_capa_failed
escape_occurred: true
```

The first value means the problem recurred after a closed CAPA, the earlier corrective action, and the contract calls that a materially more serious finding than a first occurrence. The second means an escape: nonconforming parts reached a customer, who already has them. Both values change the urgency with which `supplier-quote-request` acts, so the manager's second case arrives marked differently from his first.